A faster run comes from reducing the feature count, for instance to 20-50 features, in the file `prompts/initializer_prompt.md`; the standard number of 200 was chosen for comprehensive coverage. To have the agents build another application altogether, the file to edit is `prompts/app_spec.txt`. Both adjustments apply to the Autonomous Coding Agent Demo, which Anthropic publishes in the `autonomous-coding` folder of its claude-quickstarts repository.